**`get_final_message()` isn't defined in Ruby. What replaces it?**

*Copied a Python snippet for streaming Claude responses into our Ruby app, and that method doesn't exist. We also have C# and Rust services to update.*

Ruby's version is `stream.accumulated_message`. Each of these Anthropic SDKs has a message-accumulation helper, which collects all events from a Messages API stream into the complete `Message` object, and its name depends on the language:

- Python: `stream.get_final_message()`
- TypeScript: `stream.finalMessage()`
- Ruby: `stream.accumulated_message`
- C#: `.Aggregate()`
- Go: `message.Accumulate()`
- Java and PHP: `MessageAccumulator`
- Rust: `.accumulate()`

So your C# service needs `.Aggregate()` and your Rust service needs `.accumulate()`.